A trip-packing helper written with the Python SDK always looks up the forecast first. On Claude Opus 5 it did so with `tool_choice={"type": "tool", "name": "get_weather"}`, which returns a 400 error on Claude Opus 5.6 because forced tool use isn't supported there.

The rewritten call uses `auto`, turns on strict tool use, and names the tool in the prompt:

```python
client.messages.create(
    model="claude-opus-5-6",
    max_tokens=1024,
    # turn on strict tool use
    tools=[{**tool, "strict": True} for tool in tools],
    tool_choice={"type": "auto"},
    messages=[
        {
            "role": "user",
            "content": "What is the weather in Paris? Use the get_weather tool.",
        }
    ],
)
```

The list comprehension marks every tool strict. Real code should do that only for custom tools whose `input_schema` fits the JSON Schema limitations. Claude Opus 5.6 might still answer without calling `get_weather`, so the helper must cope with a response lacking a `tool_use` block.